**Q: ClassDojo serves children. What did it say about safety when choosing Claude?**

Safety was paramount for ClassDojo because the company is responsible for protecting children's data and maintaining trust. Brendan Kereiakes, Product Lead for Core, Growth & Teacher AI at ClassDojo, described three things in Anthropic's case study on the company: Claude handles inappropriate prompts gracefully, it maintains context better, and it stays within age-appropriate guardrails without constant supervision. These are Kereiakes's observations from ClassDojo's use and evaluation of AI models. Safety was one of the three factors, together with tone and accuracy, that led ClassDojo to select Claude for educational applications.